**Seven plus four: how the EFS Terraform file closes**

A reviewer who scrolls to the bottom of the Enterprise Frontier Safeguards (EFS) Terraform file for Amazon S3 finds eleven values exposed. Each IAM role contributes its ARN: ingest as `IngestRoleArn`, read as `ReadRoleArn`, maintenance as `MaintenanceRoleArn`, media erasure as `MediaErasureRoleArn`, the verifier as `VerifyRoleArn`, transcripts as `TranscriptsRoleArn` and review as `ReviewRoleArn`. Bucket, region, encryption key and file version follow the names `BucketName`, `BucketRegion`, `KeyArn` and `TemplateVersion`. That copy is not meant to be applied, since the customer's runnable file comes from the **Connect storage** dialog box.